An equity research associate has gathered five sample requests that her team keeps making of Claude, and she wants to package the know-how so it stops being rebuilt every time. She does not yet know what files belong in the package.

The skill-creator skill, part of the financial-analysis plugin in Anthropic's financial-services repository on GitHub, covers this in Step 2, planning the reusable contents. A skill is a self-contained package of instructions and optional resources that extends Claude. For each concrete example, the guide says to do two things: consider how to execute the example from scratch, then identify which scripts, references, and assets would be helpful when executing that workflow repeatedly. Working through all five requests this way turns them into a list of reusable resources, and that list establishes what the skill will contain.